**Q: Which event do I send to kill a single script by itself? I can't work out how a client picks one out of several.**

The client asks, and the agent does the picking. With async tools in Claude Managed Agents (beta, header `managed-agents-2026-04-01`), you send a `user.message` such as "End the load test script and leave the build running." The agent can list the primary thread's open scripts and end one of them, and the server then closes the calls that script still had open.

Nothing guarantees that the agent follows the request. If the load test must end, send a `user.interrupt` event, knowing that it ends every open script on the threads it reaches, the build included if it runs there.